**Claude rewrote my scheduled task's instructions. Do I need to reread them?**

*I let Claude tidy up the prompt for my weekly Cowork scheduled task. I'm in Manual mode, so I assume it will check with me before it opens any link in there.*

That assumption is mistaken. In **Manual** mode, Claude fetches the links in a scheduled task's prompt, meaning the task's own instructions, without asking you. Claude can write or change this prompt for you, so a link that it adds or alters there becomes one it fetches with no approval. Check the links each time Claude writes or edits the prompt.

This applies to Cowork tasks that run on your computer in the latest version of Claude Desktop. Earlier versions and tasks that run in the cloud can differ.